Two teammates at a mapping startup see the same failure on the same day. Signing in again fixes it for one of them and does nothing for the other, so Wen, their lead, wants a first step that works for both.

The failure is Claude Code's `API Error: 401 Invalid authentication credentials`, and the first step is the `/status` command. It shows which credential is active, which matters because the rejected credential can be the saved login or an approved `ANTHROPIC_API_KEY`, and each has its own fix. With only a login showing, running `/login` once replaces a revoked credential. With an `API key` row that isn't marked as not in use, the key takes precedence over the login and `/login` doesn't replace it; the key has to be rotated in the Claude Console or the variable unset.